**Getting the inner text of a peer message (TypeScript Agent SDK)**

A message from another Claude Code agent arrives in `message.content` wrapped in `<cross-session-message>` or `<agent-message>` tags, and Claude Code or the desktop app may add notes to it as well. Those notes are part of the text available to Claude, so the tagged portion alone can be less than what the model receives. For just the portion inside the tags, TypeScript Agent SDK applications on Claude Code v2.1.205 or later can read `body` on the `peer` origin, allowing for messages where that field is missing.